**I'm sketching a setup where several agents work together on a GitHub repo, remember things and stay within a spending cap. Does Anthropic-managed Claude on Google Cloud have the pieces?**

The matching Claude Managed Agents features are available on Claude Models on Google Cloud (Anthropic managed), all in beta: multiagent orchestration (with dynamic workflows and session threads), GitHub access, memory stores, and session budgets. Other beta features there include agent configurations, permission policies, vaults, outcomes, event deltas, async tools, and scheduled deployments. Some Messages API features also work with Claude Managed Agents, such as the Files API and the MCP connector. The **Availability** section of each feature's page has the details. If you plan to use self-hosted sandboxes, read the memory stores and workers entries in the offering's list of unsupported features.